`sudo install -m 0400 -o 65532 -g 65532` writes a new connect token into `data/connect-token` on a Docker Compose install of a Claude Enterprise MCP tunnel. It's used while correcting the tunnel ID, when the host's token isn't on the correct tunnel's page. Run it from the deployment directory:

```bash
(
  sudo -v && printf 'Connect token: ' && read -rs TOKEN; echo
  [ -n "$TOKEN" ] && printf %s "$TOKEN" |
    sudo install -m 0400 -o 65532 -g 65532 /dev/stdin data/connect-token &&
    sudo ls -l data/connect-token
)
```

The closing listing shows the current time and a size above zero. An added host waits for a later deployment step.